Fourteen models can drive a browser or desktop through the Python and TypeScript SDK classes on the platforms with the widest coverage. By family, they are Claude Fable (5.2, 5.1, 5), Claude Mythos (5.2, 5.1, 5), Claude Opus (5.6, 5.5, 5, 4.8), Claude Sonnet (5.6, 5.5, 5), and Claude Haiku 5.5. This full set applies on Microsoft Foundry (hosted on Anthropic), on both the Google managed and Anthropic managed forms of Claude Models on Google Cloud, and on the Claude API. There, the browser and computer use SDK toolsets run in beta through the Messages API.